The cost spreadsheet for a car diagnostics chatbot charges Claude's reasoning once per reply and nothing afterward. On Claude Sonnet 4.6, invoices for ten-turn conversations come in above the spreadsheet's figure.

Thinking tokens on the Claude API are billed as output tokens once, when they are generated, and the spreadsheet has that part right. It misses what follows. On models that keep previous thinking blocks, Claude Sonnet 4.6 among them, the kept blocks become part of later requests' input and are billed as input tokens, like the rest of the conversation history. Reasoning from turn 1 is output in turn 1 and input in the turns after it. The spreadsheet needs a line for that carried thinking. On a model where the API strips previous thinking, such as Claude Haiku 4.5, the blocks aren't carried forward as input tokens.